**Where do I find a per-member or per-model breakdown of our Claude usage? I'm an org owner on the government side and only see overview charts.**

Look for the **Breakdown** tab on the **Analytics** page of the Claude government organization admin portal. It sits right next to the **Overview** tab, which is the one you have been viewing. Keep in mind that **Breakdown** is in beta. The tab reports usage and estimated spend by member, product, or model for days that you pick. It also works a little differently from **Overview**: it counts in UTC days instead of your browser's time zone, and its figures run one to two hours behind.